**Toggle is off by default, yet Claude listed my tasks**

*Our HIPAA-ready organization runs Claude Desktop on third-party (3P) through the Enterprise Admin Console. Search and reference chats is already off, so cross-session access is fully blocked, right?*

No. **Search and reference chats** starts on everywhere except in a HIPAA-ready organization on the Enterprise Admin Console, where it starts off. A toggle that starts off stops only the search. In a task, Claude can still list and read the user's other tasks, and in a chat it can still open other sessions' artifacts. To stop both, add both names to `disabledBuiltinTools`:

```json
[
  "mcp__session_info__list_sessions",
  "mcp__session_info__read_transcript"
]
```

Be aware that `mcp__session_info__read_transcript` also removes project chats.